When a Zoom Video SDK app on Windows reconnects or a device changes, the app should handle the event as a first-class state transition. It should also reconcile each subscribe and unsubscribe transition across video, audio and share streams, and use user/session IDs as the keys for participant state. These three practices form the event and state handling check in the Video SDK Windows 5-Minute Preflight Runbook of the partner-built Zoom plugin, in Anthropic's anthropics/knowledge-work-plugins repository.